**Q: Which audio formats come out of Zoom RTMS?**

Four are listed: PCM (L16), G.711, G.722, and Opus. That list comes from the media table in the `zoom-rtms` skill, the reference for Zoom Realtime Media Streams (RTMS) in the partner-built Zoom plugin for Claude. The same table gives transcription, voice analysis, and recording as use cases for the audio stream. Audio is one of five media types that RTMS provides to your backend, alongside video, screen share, transcript, and chat, and each type has its own formats and suggested uses in that table.